A podcast-transcript summarizer crashes on startup with `RuntimeError` right after its developer upgraded to the `anthropic` Python SDK 1.x. He had added `httpx2.alias_httpx()` inside `main()`, below imports of his own feed-downloading modules, which use `httpx`.

That function redirects `import httpx` and `import httpcore` to `httpx2` and `httpcore2`, the forks that SDK 1.x is built on. It has an ordering rule: it must run before anything in the process imports `httpx` or `httpcore`, and it raises `RuntimeError` when it runs later. His feed modules had already loaded `httpx` by the time `main()` executed.

Moving the call above every other import resolves the crash:

```python
import httpx2

httpx2.alias_httpx()

# all other imports follow
```

Repeated calls are harmless, because calling it twice is a no-op. If two startup paths both reach the call, he needs no guard flag.